**I run a growing startup and suspect too much still goes through me. Is there a way to use Claude to find out where I'm the bottleneck?**

Anthropic's Founder's Playbook for building an AI-native startup has a Scale-stage exercise for this. Ask Claude to produce a bottleneck map of your current operational layer, listing every workflow, decision and approval that is currently routed through you. Then ask Claude to extrapolate what happens to each one when you are unavailable for a week. According to the playbook, the workflows that stall are the ones where you are still hands-on enough to derail progress. It then suggests comparing the results with the inventory of founder priorities and responsibilities you made with Claude.

**How do I check whether the automations we already built will hold up as we grow?**

Run an absence test. Anthropic's Founder's Playbook suggests that a Scale-stage founder pressure-test existing systems by mapping current workflows with Claude and asking what happens to each one when the founder is unavailable for a week. A workflow that stalls is one where the handoff criteria, escalation paths or exception handling still need tightening. From there, Claude can help analyze the failure points and recommend appropriate fixes, so you can update or replace your Claude Cowork automations as necessary.

**Big customers are starting to ask whether we're dependable long-term. I assume step one, per Anthropic's Founder's Playbook, is getting knowledge out of people's heads and written down?**

That's right. The playbook says the first step in scaling technical operations into enterprise-grade infrastructure is to convert institutional knowledge into a system that scales. In practice, it advises using Claude to draft and maintain the written infrastructure that enterprise procurement teams expect to see, including product documentation, support playbooks and SLAs (service-level agreements). Its reasoning is that Scale-stage buyers need reassurance that both the product and the organization can be trusted as long-term infrastructure.

**We've handled support through Discord so far. If we write up some SLAs, are we covered for enterprise contracts?**

Written service-level agreements alone don't cover it, according to Anthropic's Founder's Playbook. It advises Scale-stage founders to direct Claude Code to build the technical support infrastructure that Discord-based community support never had to provide: logging, monitoring, incident response tooling, and the observability layer that makes SLAs actually enforceable. The playbook also recommends having Claude Code audit and harden the codebase against the specific reliability and security standards that enterprise contracts require. This engineering work runs in parallel with drafting the documentation.

**What does Claude Cowork do in enterprise support?**

In Anthropic's Founder's Playbook, Claude Cowork runs the operational layer of enterprise support for a Scale-stage startup. That covers ticket routing, escalation workflows, documentation updates triggered by product changes, renewal tracking, and the reporting cadences that enterprise customer success relies on. The playbook pairs this with Claude drafting the written materials and Claude Code building the technical tooling. It says that Claude, Claude Code and Claude Cowork together give a small team the support posture of a much larger organization, which a startup has to demonstrate in order to sign a multi-year enterprise contract.

**There's a long list of things we could fix before chasing enterprise deals, and I honestly don't know what to do first. How should I order it?**

Anthropic's Founder's Playbook recommends that Scale-stage founders start from specific accounts. Pick your three most demanding prospects, or identify three ideal customers you would love to sign. Ask Claude for a gap analysis covering two questions: what documentation, SLAs and support infrastructure would the enterprise procurement team at each account expect before signing a multi-year contract, and where do you currently fall short? The output is what you use to sequence the technical and documentation work across Claude Code and Claude Cowork.

**Can't I write one strong pitch with Claude and use it for investors, buyers and analysts alike?**

Anthropic's Founder's Playbook points the other way. It says public investors, enterprise buyers and Wall Street analysts each have their own vocabulary and evaluate a company against their own standards. Claude's job, as the playbook describes it, is to translate the product's value propositions into a product marketing approach relevant to each audience segment. It also says Claude can help build foundational go-to-market (GTM) resources from scratch: market segmentation, messaging architecture, analyst relations strategy, sales playbooks and investor-facing metrics narratives.

**Once the go-to-market strategy exists, who does the recurring grind?**

Claude Cowork, in the division of labor that Anthropic's Founder's Playbook lays out for the Scale stage. The playbook positions Claude Cowork as the tactical execution layer of a go-to-market (GTM) function. The tasks it lists are content pipelines, outbound sequences, analyst briefing logistics, newsroom and PR cadences, CRM hygiene and pipeline reporting, along with the many other recurring cycles that turn GTM strategy into actual commercial motion.

**We've closed deals with a Loom walkthrough and a sales deck. I've heard that stops being enough at scale. True?**

Yes, that is the position of Anthropic's Founder's Playbook. It argues that buyers expect to evaluate a product technically, and that in the Scale phase a Loom video and a sales deck no longer suffice. The playbook says Claude Code can build the product marketing infrastructure that fills the gap: interactive demo environments, integration documentation, sandbox tenants, API references and technical one-pagers. This infrastructure also lets the go-to-market motion run asynchronously; in the playbook's words, "a well-built demo environment closes deals while you're in board meetings."

**I know my industry inside out but have never written a line of code. Doesn't that rule me out of building a serious product?**

Not according to Anthropic's Founder's Playbook, which says agentic AI now makes it possible for founders who have never written code to use their domain expertise to build products that solve sophisticated problems. It suggests putting that expertise somewhere the product can reach. Through extended conversations, projects and memory in Claude, a founder can turn industry jargon, regulatory gotchas, edge cases, frustrations and the reasons obvious answers don't work into a structured, searchable context.

**I have my own method for certain recurring jobs. How do I get Claude to follow it consistently?**

Use Skills. Anthropic's Founder's Playbook says Skills can codify a founder's recurring workflows into reusable routines that Claude runs the same way every time. Its two examples are "how I audit a commercial lease" and "how I triage a patient intake form." Skills build on the domain knowledge a founder has already captured through conversations, projects and memory. The playbook claims that over months this becomes a proprietary knowledge substrate that no generalist AI can match.

**What does domain knowledge actually change in the product? An example would help.**

Anthropic's Founder's Playbook says externalizing your domain knowledge with Claude helps encode industry-specific edge cases into the product. Its illustration is medical billing: a generalist AI billing tool breaks on 340B drug program claims, while a specialist founder's tool has specific logic for them. Claude Code does the translation work, helping turn common frustrations of other professionals in the field into validation logic, prompt refinements, or an MCP integration with a niche industry system that competitors haven't heard of.

**The "map of your moat" idea in Anthropic's Founder's Playbook: that just means writing more unit tests, right?**

No, the playbook explicitly says the test case is not a unit test. The exercise is to identify one edge case that a generic competitor would definitely get wrong in your vertical, then work with Claude Code to build a dedicated test case for it, based on a scenario you have actually seen. Each time a similar edge case surfaces, you add it. The playbook says the resulting test suite becomes "a map of your moat," meaning your defensible advantage over competitors.

**My understanding is that usage data gives us an edge a copycat can't simply purchase. Is that how Anthropic's Founder's Playbook sees it?**

It is. The playbook describes compounding value as a loop. Users generate behavioral signals, such as which outputs they accept and which they reject, and these inform the product roadmap. Each improvement makes the product more useful, which drives more usage, which creates more feedback, which drives more improvement. The playbook argues this data is time-locked, context-specific and impossible for a copycat to recreate, since nobody can buy the behavioral fingerprint of thousands of users who have refined their workflows inside your product.

**We've collected piles of user interaction data and done little with it. Where can Claude help?**

Anthropic's Founder's Playbook names three jobs for Claude here at the Scale stage. Claude can help audit whatever user interaction data the startup has collected, identify the highest-signal behavioral patterns within it, and design the feedback loop that turns ongoing usage into systematic model improvement. The playbook presents this as the way to compound accumulated user data into a defensible advantage.